**Q: I'm new to Claude Code and my team runs on Google Cloud. Is there a guided way to connect it to Vertex AI, or do I have to work out the setup myself?**

There is a guided way. Claude Code 2.1.98 added an interactive setup wizard for Google Vertex AI. You reach it from the login screen by selecting "3rd-party platform". The wizard then takes you through four parts of the setup: GCP (Google Cloud) authentication, project and region configuration, credential verification, and model pinning. If your login screen offers no Vertex AI wizard under that option, check whether your version of Claude Code is older than 2.1.98.